The `/ip-legal:takedown` skill, from the ip-legal plugin in Anthropic's claude-for-legal repository, drafts DMCA notices but does not decide fair use. It describes fair use as "the paradigmatic uncertain call" and says that sending a takedown or a counter-notice on an assumption is "a one-way door." The skill walks the four fair-use factors and flags them, and an attorney decides whether to proceed.